**Porting a Python script that loops over Claude Managed Agents sessions to Go. Is auto-pagination a Python-only perk?**

Go has it too, as do Java, C#, PHP, and Ruby. Where Python iterates directly over the list call, these Claude SDKs auto-paginate through a named method that follows the `next_page` cursor for you. For the beta Sessions API, the calls are:

- Go: `client.Beta.Sessions.ListAutoPaging()`
- Java: `client.beta().sessions().list().autoPager()`
- C#: `(await client.Beta.Sessions.List()).Paginate()`
- PHP: `$client->beta->sessions->list()->pagingEachItem()`
- Ruby: `client.beta.sessions.list.auto_paging_each`

Each one walks through every session. In all of these languages the traversal is forward-only, so moving to an earlier page means reading `prev_page` from the response and sending it as `page`.